Lars, a project lead at a construction firm, has a kickoff coming up. He needs a brand-new schedule, and the details are scattered across a scope document, a cost sheet, and an old deck. He is unsure whether to begin inside one of those files or in a chat with Claude.

Anthropic's guidance from October 6, 2026 is that starting from Claude makes most sense when you need a new file or your work spans several files. Lars meets both conditions. That points him to the Google Docs, Sheets, and Slides connectors (beta), which Claude uses to create and edit Google files from the chat, where he can paste file links and ask for the new sheet. The other route, the Claude for Google Workspace add-on, works in a sidebar on the open file.